A reviewer who hovers over a data cell in the tabular-review skill's `Review` sheet sees the quote behind the value and where it came from, because each such cell carries a comment with that information. The same details are stored, formatted as `[quote] | [location]`, in a hidden column placed after every data column. Anthropic's Excel Output Spec for the corporate-legal plugin calls that column `_source`.